# Questions about finding and loading extensions in Claude Code

**Can Claude find a claude.ai connector for me?**
In a cloud session, yes. `SearchMcpRegistry` runs a keyword search over claude.ai connectors, and `SuggestConnectors` makes suggestions from what that search returned. Neither tool is available outside cloud sessions.

**What about plugins and skills?**
`SearchPlugins` covers your claude.ai plugin catalog and `SearchSkills` covers claude.ai skills. To offer additions, `SuggestPluginInstall` displays a card of suggested plugins, and `SuggestSkills` displays a card of claude.ai skills you can add. These four follow the availability of `ListPlugins`: a cloud session or the desktop app is required, and they aren't available on third-party providers.

**Why did Claude Code ask before running a skill?**
A skill is a reusable prompt-based workflow, and the `Skill` tool executes it. That tool can request your approval when the skill sets `allowed-tools`, `disallowed-tools`, or `hooks`, or when an MCP server supplied the skill.

**An MCP server is still connecting. Do I need to restart the session?**
No. MCP servers add custom tools, and Claude Code can wait for servers that are connecting in the background so that a request can use those tools. With tool search disabled, `WaitForMcpServers` waits for one or more servers. With tool search enabled, that tool doesn't appear, since `ToolSearch` handles the wait.

**What else does `ToolSearch` do?**
When tool search is enabled, `ToolSearch` searches for deferred tools and loads them.